# Worked example: planning a new hire's first day

The onboarding reference of the hiring-screener skill, part of Anthropic's Small Business plugin, claims that a bad first day is the most common cause of a hire not sticking, and that it is entirely preventable. It says the failure is almost always the same: the hire's access does not work, and nobody knows what they should be doing. To deal with the second problem it calls for a specific day-one schedule and gives this example:

```
7:00  Ray - welcome, paperwork, walk the shop
8:00  Marcus - truck, tools, inventory
9:00  Ride along with Marcus, 3 service calls
3:00  Ray - questions, what week 1 looks like
```

Each line has a time, a named person and an activity. The schedule comes from the "people and schedule" group of the skill's onboarding checklist, which asks for day one hour by hour. That group also records who the hire reports to, who they shadow in week one, and introductions to everyone they will work with.

The 8:00 slot, with its truck and tools, depends on the checklist's equipment group. Tools, laptop or tablet, uniforms, personal protective equipment (PPE) and vehicle are to be ordered with enough lead time that the first day is not spent waiting.

The access problem is handled before this schedule begins. The reference's instruction is "Confirm access works the day before, not on the morning," and it names email, keys, alarm code and vehicle as the things to check. It ranks this check as the single highest-value item on the whole onboarding checklist.